**Q: Which errors should I handle when disabling a key?**

The Claude API's Disable API Key endpoint, `POST /v1/organizations/api_keys/{api_key_id}/disable`, has two specific error codes: `api_key_requester_unconfirmed` and `sandbox_egress_restricted`. Each appears as the value of `error.details.error_code` in the response body, and both come with HTTP status 403.

Since the status is the same for both, read `error.details.error_code` to tell them apart. The endpoint can also return the general HTTP errors that any Claude API method can return, so your handler needs a path for those too.